`Base64PdfSource` carries a base64-encoded PDF in the Claude API C# SDK. The caller supplies `Data`, and the class sets `MediaType = "application/pdf"` and `Type = "base64"` automatically. It goes into a `DocumentBlockParam`, which can share a user message with a `TextBlockParam` holding the instruction, inside a `List<ContentBlockParam>`.

```csharp
new UserMessageParam {
    Content = new List<ContentBlockParam> {
        new DocumentBlockParam { Source = new Base64PdfSource { Data = base64String } },
        new TextBlockParam { Text = "Summarize this PDF" },
    },
}
```